A connector, in Claude for Government, gives Claude access to another service, for example a search tool that an agency runs. A plugin does a different job: it is a package that changes how Claude works. Plugins can add skills, slash commands and sub-agents. They can also carry hooks, which run automatically on the member's machine at defined points in a session, and they can declare MCP servers of their own.